**How a user chooses a role during Cowork onboarding**

During Cowork onboarding, a user can click a chip for their role and have a plugin matching that role installed. The roles on offer come from the client, so there is nothing to pass in, and the input is an empty object. Until the user answers, the call does not return. The TypeScript Agent SDK tool that draws this chip row is `ShowOnboardingRolePicker`, whose input type is `ShowOnboardingRolePickerInput`.

```json
{}
```